A hard delete and a user deletion leave a chat in different states in the Claude Compliance API. A hard delete, made by a Compliance API call or by expiry under the organization's retention policy, causes reads of the chat to fail with 404 `Chat conversation not found`. A user deletion, made in claude.ai, produces no 404: the chat can still be read, its `deleted_at` field is populated, and its message content is absent.